Inference requests sent through an Anthropic Workspace with a user profile attached must each name that profile. A Terraform configuration can tell whether the rule applies to a given Workspace by reading one value, which is null when no profile is attached and is the profile's ID otherwise. The Anthropic Terraform provider returns it as `user_profile_id` in the `anthropic_beta_workspace` data source.